**The "What to Expect" Template in Claude for Financial Advisors**

Claude for Financial Advisors is a plugin from Anthropic that gives advisors ready-to-run workflows for Claude Cowork. It consists of skills written as plain instructions in Markdown and JSON, and its files are in the GitHub repository anthropics/claude-for-financial-advisors. The repository describes the project as a reference implementation that is not actively maintained or monitored and is provided AS IS, without warranty.

One of the skills, prospect-intake, includes a template for a short document addressed to a prospect, meaning a potential client. The file is `skills/prospect-intake/templates/what-to-expect-template.md`, and it opens with this header:

```markdown
# What to Expect — [Prospect Name]
**Prepared:** [date] · **Advisor:** [name]
```

The title carries the prospect's name, and the line beneath it records the date the document was prepared and the advisor's name.

Three numbered sections follow the header: "What We Received," "What Happens Next," and "Who You'll Hear From, and When."

The first section is an inventory. It lists the files and accounts that were reviewed, and the template asks for that list in plain English. Its example of the intended wording is "your 401(k) statement and brokerage account export."

The second section contains no placeholder. It is a single sentence that is already written: "We are now preparing your full proposal from the information you provided." The "What to Expect" document is therefore separate from the full proposal, which it describes as still in preparation.